The retail boutique example for the content-strategy skill, in Anthropic's Small Business plugin, relies on three inputs. Sales data comes from QuickBooks, and the sample shop supplies 18 months of it. The second input is the metric the owner cares about, which in the sample is revenue. The third is the owner's own account of peak and slow seasons, given in the sample as "We peak April–May and November–December. Dead in July–August."